An idle carrying `retries_exhausted` in Claude Managed Agents (beta) means that an error made the agent's turn fail. Either the retries were used up or the error can't be retried, as with a billing failure. The stop reason describes the turn and isn't necessarily final. A workflow run (an execution of an agent-written multi-agent program) might still be running. If a run ended and the agent has yet to read its result, the server starts another turn without input from you, the session returns to `running`, and you should wait for the next idle.